Four scores are possible for `confidence` in the Zoom plugin's example `zoom-general` router, kept in the knowledge-work-plugins repository: 0.5, 0.65, 0.78 and 0.9. Which one applies depends only on the number of keyword signals that the query set to true. No signals yield 0.5, a single signal yields 0.65, two or three yield 0.78, and four or more yield 0.9. The count is taken with `Object.values(s).filter(Boolean).length`, where `s` is the signals object, inside the function `confidenceFromSignals`.